Claude Fable 5.2 treats prompt lines that ask for less thinking differently from Claude Fable 5.1. The older model usually follows an instruction such as "answer directly without deliberating." In Anthropic's testing, that kind of line didn't stop Claude Fable 5.2 from thinking at `medium` effort and above. At `high` and above, it thinks before almost every reply. Effort is the API parameter that controls thinking depth, and a lower effort level is the fix for turns where easy requests take too long or cost too much.